The limit of `memories.retrieve` in Claude Managed Agents memory stores (public beta) is that it always returns the current head, the latest state of the stored text file. It cannot show what the memory held earlier.

```python
mem = client.beta.memory_stores.memories.retrieve(memory_id, memory_store_id=store.id)
print(mem.content)  # current head
```

For prior states, turn to the version endpoints, exposed in the Python SDK under `client.beta.memory_stores.memory_versions`. Versions are immutable snapshots, and they accumulate for the lifetime of the parent memory.